# How to run a side task in a Claude Code fork and watch it

A fork is a Claude Code subagent that begins with your whole conversation. This procedure drafts tests in a fork while you continue the implementation.

1. **Start the fork.** Type `/subtask` followed by the task:

   ```text
   /subtask draft unit tests for the parser changes so far
   ```

   The opening words of the task become the fork's name. The command works whether or not fork mode is on. Fork mode, which is on by default, is the setting that lets Claude start forks on its own. `/subtask` isn't available when agent view is turned off, and `/fork` starts the fork in that case.

2. **Keep working.** The fork runs in the background. A panel under the prompt input lists one row for the main session and one for each fork.

3. **Check on it with the panel keys.**

   | Key | What it does |
   | :- | :- |
   | `↑` / `↓` | Moves between rows |
   | `Enter` | Opens the selected fork's transcript, where you can send follow-up messages |
   | `x` | Stops a running fork, or dismisses the row of one that is no longer running |
   | `Esc` | Returns focus to the prompt input |

   `x` has two exceptions. It types into the prompt when the main session row is selected, and also on the row of the fork whose transcript you opened with `Enter`.

4. **Read the result.** It arrives as a message in your main conversation. Claude Code removes the row after a successful finish. A fork that failed or that you stopped keeps its row for 30 seconds, as any other background subagent does.